**When does the Compliance API Activity Feed return consent events? I see fewer than I expected.**

The two consent activity types are `user_consent_recorded` and `user_consent_revoked`. The Activity Feed (`GET /v1/compliance/activities`) returns them only when the activity has an `organization_id`. A consent activity without one is not returned.

The recording date makes no difference: the condition applies to old and new consent activities alike. Widening your `created_at` window therefore will not surface consent activities that lack an `organization_id`, and every consent entry you do receive is tied to an organization.